A data engineer's pipeline-debugging agent queries logs thirty times per investigation, and she plans to write code that avoids re-uploading the growing history on each call.

If the agent runs in the Claude SDK's beta tool runner, that work may already be done. The runner uses a message thread by default. This beta Messages API feature keeps the conversation on the server for a short time, so later requests send only new messages. Two conditions must hold: the SDK release ships the message thread helper, and the platform supports threads. The first releases with the helper are Python 2.2.0, TypeScript 1.2.0, Go v2.2.0, Java 3.2.0, C# 13.2.0, PHP 1.2.0 and Ruby 2.2.0.

The default brings a constraint: on the thread, `system` and `tools` can't change between turns. An agent that changes them mid-run needs a new runner for the change, or a runner created with the thread turned off. Pricing and rate limits are unchanged by threads.